**I keep seeing an Azure plugin for Claude. What's actually inside it?**

The Azure plugin, listed in the Claude plugin marketplace on claude.com, integrates two things: the Azure MCP server and a set of specialized Azure skills. Its listing states the purpose in one line, "Transform Claude into an Azure expert," and says that the plugin brings the server and the skills together "to move beyond generic advice." The expert label is the listing's own description of the plugin. In support of it, the listing says that the plugin enables Claude to perform real-world tasks across 50+ Azure services, such as listing resources and validating deployments.